The `### Commercial rates` lines in a Claude for Manufacturing plant setup file record only the state of each rate. That file, which holds the `## Plant context` block, never contains a rate value, and `plant_setup.py render`, the command that rebuilds the readable view on the plant's private pages, refuses one if it is there. The same restraint applies to the readable view on the `Plant rates: <company>` page, which displays each rate's state and never the number.